Preserved thinking adds a risk beyond prompt cache misses in the Claude API. On models with preserved thinking, an edit to the tools, the system prompt or an earlier message invalidates the thinking blocks that come after the edit. Modifying a tool definition or adding the web search tool are examples. A request that sends those invalidated blocks back can receive a 400 error. Changing tools or instructions by appending a message avoids it.